A wedding seating planner shows its suggestions appearing word by word. The front-end developer wants a "getting expert input" badge that turns on and off at the right moments, without guessing from timers.

Streaming a Messages API request with the advisor tool (beta, header `advisor-tool-2026-03-01`) gives clear markers. The executor is the model writing the reply, and the advisor is the stronger model it consults, whose sub-inference does not stream.

1. A `server_tool_use` block with `name: "advisor"` announces the call.
2. At that block's `content_block_stop`, the stream pauses. Show the badge.
3. One `content_block_start` event delivers the whole `advisor_tool_result`, with no deltas. Hide the badge.
4. Executor text resumes streaming.
5. A `message_delta` event brings the updated `usage.iterations`, including the advisor's token counts.

No code is needed to assemble advice from fragments, since it arrives complete.